Getting a certificate that you issued to the proxy of a Claude Enterprise MCP tunnel on Kubernetes happens before deployment. Together with an Owner, add the issuing certificate authority to the tunnel. Run the server certificate check, and stop if it fails. After a pass, swap the `certificates` block of the Helm `values.yaml` for `serverCertSecret`, and load `tls.crt` and `tls.key`. The "Your own server certificate" option calls this Secret `tunnel-tls`.

```yaml
certificates:
  serverCertSecret: tunnel-tls
```

```bash
# Run where tls.crt and tls.key are
kubectl -n mcp-tunnel create secret generic tunnel-tls \
  --from-file=tls.crt --from-file=tls.key
```